Claude Code has three surfaces that customer-managed encryption keys (CMEK) on Claude Enterprise handle differently:

- **CLI:** encrypted with the organization's key, message content included.
- **Web:** off. Members can't start new sessions, even if an owner turns the product on.
- **Desktop:** off by default. An owner can turn it on for local sessions on the Claude Code page under **Organization settings** in claude.ai, at `claude.ai/admin-settings/claude-code`.